A freelance infrastructure consultant, Tomás, is writing a reusable module that reads a client's list of Anthropic tunnels. Before he designs the module's inputs, he wants to know which settings he has to ask the client for and what type each one should be.

None of them is required. The `anthropic_beta_tunnels` data source in the Anthropic Terraform provider (public beta) takes three arguments, and all three are optional:

- `betas` (List of String): extra values for the `anthropic-beta` header.
- `include_archived` (Boolean): whether archived tunnels are returned.
- `max_items` (Number): the most items to fetch.

An empty block is therefore valid, and Tomás can set only the arguments he needs:

```hcl
data "anthropic_beta_tunnels" "client" {
  include_archived = true
  max_items        = 25
}
```